**The document summarization step of Summary Indexed Documents**

Document summarization is the first step of Summary Indexed Documents, the document-level Retrieval-Augmented Generation method in the Claude Cookbook guide "Summarization with Claude" (August 7, 2024). Only a subset of each document's text is queried and quickly summarized. All the summaries that result must fit within the language model's context window. The guide's Python implementation takes its subset with a slice inside the prompt, noting that the initial ranking does not need much information:

```python
prompt = f"""
Sublease agreement text:
{content[:2000]}...
Summary:
"""
```